**Q: We've connected a tool to our private channel for Claude Tag. A teammate suggested adding a few more people to the channel so they can follow along. Any reason not to?**

Think about the tool before you add them. Claude uses a connected tool through an account created for it, and whatever that account can read is available to every member of the private channel through Claude. The channel's member list is therefore the access list for that tool. Someone added only to follow the conversation can also have Claude use the tool, within the access that Claude's account was given. Keep the member list tight, and keep Claude's account to the least access the work needs.